**Q: What's the layout of an entry README in claude-code-playground?**

The README template for entries in Anthropic's claude-code-playground repository begins with the entry's name as the title, followed by one or two sentences saying what the entry is and why it is being shared. Seven sections come after that, in this order:

1. What this shows
2. Demo
3. How it was built
4. Run it
5. Notes / limitations
6. Dependencies
7. Third-party notices

"What this shows" is where the author states what a reader should take away, and the template asks them to be specific about the capability, pattern or setup on display. The template file lives at `_template/README.md`, and authors are told to fill in every section.